Sixty seconds and thirty seconds are the two default time limits for Claude Code hooks, as given by the hook-development skill in the plugin-dev plugin. The 60-second default covers command hooks (those that run bash), while the 30-second default covers prompt hooks (those that have an LLM evaluate a prompt). To use a different limit, a hook author adds the `timeout` field, as in `{"type": "command", "command": "bash script.sh", "timeout": 10}`.